**claude-mythos-5 and claude-fable-5 in Anthropic.Aws 0.5.0**

claude-mythos-5 and claude-fable-5 are two models that gained support in version 0.5.0 of Anthropic.Aws, the AWS package of the Anthropic C# SDK. That version was released on 2026-06-09. The same API feature included support for server-side fallbacks on refusal, meaning fallbacks that are handled on the server side when a request is refused. The model identifiers are:

```text
claude-mythos-5
claude-fable-5
```